Claude Haiku 5.5 (`claude-haiku-5-5`) has no support for server-side fallback. That option retries a request on another model inside the API after a safety classifier refuses it, and adds the second model's events to the stream that's already open. With Claude Haiku 5.5, the retry that remains is client-side fallback in the SDK, which covers only some refusals in a stream. An app on this model should still check for `stop_reason` `"refusal"` in the Messages API.